**Which symptoms justify paying to see the workflow?**

*Each workflow printout bills a turn. When does it earn that in Claude Managed Agents?*

Beyond improving a finished run, three situations justify it in Claude Managed Agents (beta). One is results that differ from run to run. Another is a phase that is open while no thread gets created. The third is the first run after you changed the agent's system prompt. In each case, ask the agent to print the dynamic workflow, the plan it wrote for the run, once the work is done. Routine tasks don't need it: you can follow a run through events such as `workflow_run.created` and `workflow_run.status_ended`, and you can report a run's result or cost without ever reading the workflow.